Stable status applies to turning off thinking, the Claude feature for answering with no up-front thinking, on seven platforms: the Claude API, Claude Platform on AWS, Amazon Bedrock, Amazon Bedrock (bedrock-runtime), Microsoft Foundry, and Claude Models on Google Cloud in its Anthropic managed and Google managed forms. The feature is eligible for zero data retention (ZDR), though restrictions apply to Covered Models. On each platform, Claude Sonnet 5.5 uses `between_tools` while Claude Opus 5 and Claude Haiku 5.5 use `disabled`, at `high` effort or lower.